Two teammates at a tax-software startup share one agent and have different complaints. Ravi says it costs too much to run on a frontier model. Elena says users wait too long for answers. Both have been changing several settings at once and guessing at the effect.

The Claude Cookbook has an eval-driven guide for each of them, where an eval is a test that measures the agent's results. "Cost Optimization on the Claude API" (August 2026) fits Ravi: it applies the Claude API's cost levers one at a time to run agents on frontier models at production cost. "Latency Optimization on the Claude API" (November 2026) fits Elena: it tests each of the API's latency levers on a real eval to find the fastest agent configuration that still meets an accuracy bar.